**Claude adoption insights by team, department, and location**

AI usage and adoption insights split by team, department, and location, plus findings on prompt injection and sensitive-data exposure, are what Harmonic Security reports for Claude. Proprietary detection models classify each interaction, whether it happens on Desktop, Web, Mobile, Claude Code, or Cowork. Harmonic relies on the Claude Compliance API, Anthropic's interface for monitoring Claude from security tools. That API exposes conversation content for Claude Enterprise but not prompts or model responses for Claude Platform.